**`thread` (Claude API, beta)**

`thread` is an optional beta parameter for server-held conversation state, called a Thread.

```json
{"thread": {"type": "create"}}
```

This value asks the server to hold the conversation's state under the response's `id`. A later request with `{"type": "continue", "previous_message_id": ...}` resumes from a previous response, so it sends only the new turn's messages. Using `thread` does not change the shape of the response.